The Advanced tier is the highest of the three capability tiers (Foundation, Enterprise, Advanced) in Anthropic's guide "Zero Trust for AI Agents." For most organizations it is aspirational and goes beyond day-to-day needs. It becomes the baseline where the stakes demand it: highly regulated industries, national security applications, deployments where a breach carries severe operational or financial consequences, or threat models that include sophisticated adversaries.